Mei's export job for a university research group tries to walk through all skills on the Claude API by sending `page=2`, `page=3` and so on, as she would with a numbered catalog. She also isn't sure how the loop should know when to stop.

Pagination on the beta List Skills endpoint (`GET /v1/skills`) uses tokens. Each response includes a `next_page` field, and the `page` query parameter expects that string, copied from the previous response. When `next_page` is `null`, no further results exist, which is the loop's exit condition.

So her job makes a first call without `page`, saves the returned token in `NEXT_PAGE`, and then sends:

```bash
curl "https://api.anthropic.com/v1/skills?page=$NEXT_PAGE" \
    -H 'anthropic-version: 2026-10-21' \
    -H "Authorization: Bearer $ANTHROPIC_API_KEY"
```

It repeats this with each new token until a response carries `null`.